**`claude_ai_ccr_sharing_enabled` and `claude_ai_ccr_support_sharing_enabled`**

These two similar names are separate update types in the Compliance API, found in the `updates` array of a `ClaudeOrganizationSettingsUpdated` activity from `GET /v1/compliance/activities`. `claude_ai_ccr_sharing_enabled` means the organization's Claude.ai remote Claude Code session sharing setting was changed. `claude_ai_ccr_support_sharing_enabled` means the Anthropic support access setting for Claude Code sessions was changed. In both cases `current_value` and `previous_value` are optional booleans that may be null.